**Recovering from a scope error in an MCP client**

To recover from an `insufficient_scope` error, an MCP client first reads the error details and then works out which scopes it needs. Next it starts (re-)authorization with that set of scopes. Once it holds the new authorization, it sends the original request again, with only a few attempts allowed. This four-part sequence is what the Model Context Protocol authorization specification, version 2026-07-28, defines as the step-up authorization flow for HTTP-based transports.